For a remote MCP server, there is a better place to send diagnostic messages than stderr, according to the server-capabilities reference in the `build-mcp-server` skill. The alternative carries structured messages with levels, so that the client can filter them. It asks nothing of the client, and stderr remains the fallback. This is MCP logging, and a server declares it with the capability `logging: {}`.